The "End-to-end 4D workflow" exercise in Claude Academy's AI Fluency for K-12 Educators course brings together the four Ds (Delegation, Description, Discernment, Diligence), which educators have previously practiced separately, on a real task from their own work. It has three parts: Part I, choose your task; Part II, run the full workflow; and Part III, debrief. The goal is a completed, usable output that the educator owns, along with a record of how they got there.